Seeing two dates for one Claude API tool, such as `text_editor_20250124` and `text_editor_20250728`, doesn't tell you that the earlier one is outdated; that pair is split by target model. Other pairs differ by added capability, by algorithm variant, as legacy versus newer, or as a successor to beta versions. Older versions stay available to keep existing integrations working. The date itself is the `_YYYYMMDD` version suffix, and a new one appears when a tool's schema, behavior or model support changes.